A role permission answers two questions: what may be done, and to what. The Anthropic Terraform provider (public beta) reports the granted action as the String `action` and the thing it applies to as the nested Attributes `resource`. These pairs cannot be set, only read, and they arrive in the list named `items` on the `anthropic_beta_rbac_role_permissions` data source. This output collects each action:

```hcl
output "actions" {
  value = [for p in data.anthropic_beta_rbac_role_permissions.role.items : p.action]
}
```